**I chose `mcp-tunnel-3`. What all gets that name on Helm?**

*Just the release, I assume? Adding a Claude Enterprise MCP tunnel stack install beside an existing one.*

More than the release. Use `mcp-tunnel-3` for both the Helm release and the namespace. The Secret that holds the certificates takes the same name, so look for it as `mcp-tunnel-3` too.

Do the setup from a new directory. The existing install has its own `values.yaml` and `rendered.yaml`, and working elsewhere lets it keep them. From then on, put the new name in place of `mcp-tunnel` in every step and command for the new install, during setup and later, but not in commands for the existing install.